**Q: If I run prospect intake in Claude for Financial Advisors, I get a finished proposal with an allocation and a fee quote, right?**

No. The prospect-intake skill in Anthropic's Claude for Financial Advisors plugin covers the intake step only. It does not produce the proposal, recommend an allocation or quote fees. It cleans the prospect's account files and writes a detailed analyst handoff, along with a prospect summary and a "what to expect" memo. The full investment proposal, meaning the proposed allocation, expected outcomes, fees and transition plan, is built by your firm's analysts working from that handoff. The skill's instructions state that the proposal "is not generated here."